**Two kinds of company in Common Room's prospect skill**

Anthropic's GitHub repository anthropics/knowledge-work-plugins contains a partner-built plugin for Common Room, and one of its skills, at `partner-built/common-room/skills/prospect/SKILL.md`, handles list-building. The prospect skill builds targeted account or contact lists with Common Room's Prospector and saves the ones that fit to Common Room and a segment. Requests such as "build a prospect list", "show me companies hiring [role]" or "score these domains" trigger it.

Much of the skill rests on a distinction between two object types. A `ProspectorCompany` is a company that is not yet in Common Room. Its filters and fields are firmographic and technographic only: industry, size, geography, funding, revenue and tech stack. It has no signals, scores or activity. The skill assigns this type to net-new lists, territory planning and top-of-funnel expansion.

An `Organization` is a company already in the workspace. This type adds filters for signals, scores, segments, CRM data and custom fields. It is the skill's choice for prioritizing warm accounts, finding expansion candidates and spotting intent within existing pipeline.

Claude is instructed to settle which type is in play before it runs any query. Some requests could mean either one, and the skill's own example is "Show companies hiring AI engineers this month". For such cases it supplies a question to put to the user:

> "Are you looking for net-new companies not yet in Common Room, or filtering accounts already in your workspace?"

The separation carries through to the output. The skill tells Claude never to mix `ProspectorCompany` fields and `Organization` fields in a single list, and it defines a separate results table for each type.